**What should I type to get a scored UX comparison of competitors?**

*Folder's ready in Claude Cowork. Need wording.*

With your working folder selected (competitor screenshots, your own current screens and your rubric), use this prompt:

```
Run a heuristic audit of these competitors. Score each screen against Nielsen's ten heuristics plus our three custom ones, note where each competitor is stronger or weaker than us, and end with the three patterns worth stealing and the three to avoid.
```

It asks Claude for per-screen scores on thirteen heuristics, a comparison against your own product, and a closing recommendation. The prompt works in Claude Cowork whether or not the Design plugin is installed.